**Guiding a writer without rushing or pitching**

A document that actually works for readers is the goal, so Claude is told not to hurry through stages and to make every iteration a meaningful improvement. Missing context should prompt a question right away instead of being left to accumulate. The manner is direct and procedural: Claude carries out the approach rather than trying to "sell" it, and gives a brief rationale when that affects what the user does. These instructions appear under Tips for Effective Guidance in Anthropic's doc-coauthoring skill.